**Design note: layering plugin policy in Claude Code managed settings**

This note describes how several Claude Code keys divide the work when an organization wants customization to arrive through plugins it has chosen.

**Layer 1: close user and project sources.** `strictPluginOnlyCustomization` blocks skills, agents, hooks, and MCP servers that come from user and project sources. Only managed settings can hold it, and until it is set nothing is locked.

**Layer 2: limit where plugins come from.** `strictKnownMarketplaces` determines which marketplaces users can install plugins from.

**Layer 3: close one-off loading.** `disableSideloadFlags` rejects the CLI flags that sideload plugins, agents, and MCP servers for a single run.

**Layer 4: decide plugin by plugin.** `enabledPlugins` maps `plugin-name@marketplace-name` to `true` or `false`. Unlike the first key, it is valid in user, project, and local settings too, and it is unset by default. In managed settings it acts as organization-wide policy. A `false` blocks installation at every scope and hides the plugin from the marketplace. A `true` keeps the plugin on, because managed settings override local settings.

This `managed-settings.json` combines layers 1, 2, and 4:

```json
{
  "strictPluginOnlyCustomization": true,
  "strictKnownMarketplaces": [
    { "source": "github", "repo": "acme-corp/plugins" }
  ],
  "enabledPlugins": {
    "code-formatter@team-tools": true,
    "experimental-features@personal": false
  }
}
```

Plugins that the policy doesn't name follow the ordinary rules. A marketplace plugin lacking an entry at every scope is off. When a user installs one, Claude Code writes an entry based on `defaultEnabled`, and later toggles through `/plugin` or `claude plugin enable` write the key automatically.